A database engineer has been burned before by code generators that wrote against an old version of an interface after the development kit changed. He asks whether the same thing could happen when building add-ons for VillageSQL, which is MySQL with extensions. The `vsql-extension-builder` skill from the VillageSQL Skills plugin handles this by not relying on hardcoded references. It dynamically discovers the current API of the VillageSQL Extension Framework (VEF) by reading the live SDK headers. The plugin's marketplace listing gives the reason: this approach keeps the skill compatible across SDK updates. When the SDK changes, the skill works from what the headers declare at that point and not from a fixed description stored in the skill.